`modelOverrides` is a Claude Code setting that maps individual Anthropic model IDs to the provider-specific strings Claude Code sends to your provider's API. When a user picks a mapped model in the `/model` picker, Claude Code sends the configured string in place of its built-in default. The setting works at the level of versions. The family-level environment variables, such as `ANTHROPIC_DEFAULT_OPUS_MODEL` and `ANTHROPIC_DEFAULT_SONNET_MODEL`, hold only one model ID per family alias, so `modelOverrides` is the right choice when several versions in one family each need a separate provider ID.